`client.messages.parse()` is the recommended Claude SDK method for structured outputs, the Claude API feature that holds a response to a JSON schema. It validates responses against your schema automatically. Code that calls `messages.create()` directly supplies the schema through a request parameter of this shape, where the dots stand for the format definition:

```
output_config: {format: {...}}
```